Progress in frontier models was outrunning one cybersecurity company's original expectations: the advances were speeding up what is possible more quickly than the company had anticipated at the time it began building. That assessment came from Galina Antova, who leads Kai as CEO and is one of its co-founders. She made the remark in Anthropic's case study on Kai, which covers the company's AI-native platform for autonomous defense and its use of Claude for analysis.